**A customer's own agreements with Anthropic stay behind when your app bills them**

Four protections that a customer may have on their Claude organization don't reach the Claude API requests your app bills to them: their IP allowlist, customer-managed encryption keys (CMEK), business associate agreement (BAA), and zero data retention (ZDR). The requests run in the app operator's organization, so the operator's retention and keys apply. A customer that needs HIPAA, FERPA, or CMEK coverage for that usage must therefore not be offered Linked billing, the beta Claude Platform OAuth feature that bills an app's usage to customers.